Batch prediction on Google Cloud falls outside Enterprise Frontier Safeguards (EFS), so a platform serving Claude to its own end customers can't count on EFS to cover that work. A platform planning to use a regional endpoint, instead of US multi-region, EU multi-region or Global, has a step to take beforehand, which is asking its Anthropic account team. Both points hold for the EFS beta on Claude models on Google Cloud (Google managed).